A veterinary scheduling assistant shows every clinic as **Linked**, but a forgotten reminder script has been getting 403 responses since the team tightened billing rules last week.

The cause is `disable_operator_only_auth`, the setting that turns off operator-only authentication in Linked billing (Claude Platform OAuth, a Beta Service). While it is on, only a customer's own OAuth access token can bill that customer. A request sent by the operator service account alone with `bill_to: "user_profile"` for a linked customer gets `403 user_profile_not_billable`. The customer's status stays **Linked**, so your logs are the place to watch for this error.

The service account keeps two abilities: managing user profiles and sending the requests that you pay for. To bill a clinic, the script must use that clinic's access token, or the team can turn the setting off to restore the default.